Among the features of Claude in Microsoft Foundry at its November 18, 2025 launch, prompt caching was accessible in both of its forms, 5-minute and 1-hour. The offering, which brought Claude models to Azure customers, also included these parts of the full Messages API from the first day:

- Extended thinking
- PDF support
- Files API
- Agent Skills
- Tool use